For a retail organization setting its 2026 priorities, Anthropic describes a sequence of three essential steps for AI adoption. Stakeholder alignment and governance come first, as the foundation. Carefully chosen pilots follow, and these begin with lower-risk applications. After that, the organization scales whatever has worked and builds its organizational capability at the same time. This sequence is the content of Anthropic's Enterprise AI Transformation Guide for Retail.